**Q: How do I actually get my audit documents in front of Claude Cowork? I haven't installed anything yet.**

Begin by downloading Claude Desktop, the Claude desktop app, and starting a new task. You then have two ways to supply the documents. One is to give Claude access to the folder that contains your audit documents, which lets it read everything inside. The other is to use the + button to add individual files. Folder access suits a large, unsorted collection, since Claude can process the whole folder at once. Whichever way you choose, include your audit scope or control framework in the prompt so that Claude can categorize the documents against it.